An insurance-claims summarization company already stores data in a bucket of its own through Claude Platform. Now an insurer wants its own bucket attached, and the engineer assumes that adding one more destination can't touch the existing arrangement.

That assumption isn't safe under Enterprise Frontier Safeguards (EFS). Attaching a customer's bucket can affect whether Transcripts and Safety Cases arrive in the organization's buckets, and this includes the company's own bucket, not just the insurer's. For that reason, during the beta, the company should talk to its Anthropic account team before it attaches a customer's bucket or registers the customer's key. The engineer should also read what the customer can see before connecting the bucket. The conversation with the account team comes ahead of the Claude Console or Admin API step, for Amazon S3 and Google Cloud Storage alike.